**Custom worker code plus platform credentials**

For one group of Claude Managed Agents (beta) users, self-hosting a sandbox includes a programming task. They can't run a prebuilt worker, so they author the program that carries out tool calls and returns results. Their worker skips the environment key and signs in with the cloud platform's credentials. The service it talks to is still operated by Anthropic. This combination applies on Claude Models on Google Cloud (Anthropic managed).